**Q: What do DoorDash's strongest teams look like now that they use Claude?**

Many of them include people from outside engineering. Andy Fang, DoorDash's co-founder and CTO, said in an Office Hours interview with Claude Code creator Boris Cherny that "a lot of our best teams have designers and product managers embedded directly in the software development cycle." He added that they are all using Claude to empower themselves. Fang made the claim about a lot of the best teams, not about every team at DoorDash. He brought it up after explaining that the company was encouraging functions adjacent to engineering to adopt Claude and had set goals for designers to ship code to production.